A zero data retention (ZDR) eligibility mark sits on a Claude user profile and covers exactly one end customer, the customer of yours whom you checked. You need it in order to offer that customer ZDR, and the marked profile must not be reused for anyone else. Setting the mark is also a statement to Anthropic that you established eligibility as your terms require. Where those terms require records, it states that you hold them, and Anthropic might audit them.